`AddTools`, `AddToolParams`, `RemoveTools` and `RemoveToolsByNames` are methods on the tool runner in Anthropic's Go SDK (created with `client.Beta.Messages.NewToolRunner`). They change which tools Claude has in the middle of a conversation while keeping the prompt cache. None of them edits `runner.Params.Tools`; the runner reports the change to the model in a `role: "system"` message. Editing `Params.Tools` directly is the wrong route: on a message thread (the runner's default) it cannot change between turns, and with no thread a change invalidates the prompt cache for the whole conversation. All four methods need the `inline-tools-2026-09-15` beta.

```go
runner.AddTools(dbQueryTool)
runner.RemoveToolsByNames("db_query")
```